**`json.loads(keyword_json)` and `data["keywords"]`**

`json.loads(keyword_json)` parses Claude's keyword output in the Claude Cookbook's Pinecone retrieval-augmented generation recipe (Python, February 18, 2024, using the older claude-2.1 model). The variable `keyword_json` holds the JSON object containing the search keywords that Claude generated. After parsing, `data["keywords"]` gives the list of keywords. The recipe asks for JSON precisely so that the keywords are easy to parse from Claude's output.

```python
import json

data = json.loads(keyword_json)
keywords_list = data["keywords"]
print(keywords_list)
```